A `403` without an `error_code` can come back on any Claude Tag API request (beta, Claude Enterprise organizations only), reads included, if the organization uses a customer-managed encryption key, or CMEK. That holds even though the checks on Bundle changes don't cover reads. Using CMEK also explains a `403` on a remove-only request, and it makes additions to a Bundle fail with `400` `cmek_operation_unsupported`, `400` `cmek_not_ruled_out`, or `403` `compliance_configuration_restricted`.